`openpyxl`, `pandas` and `markitdown` are described as preinstalled by the xlsx skill in Anthropic's anthropics/skills repository. The skill instructs Claude not to run `pip install` first, but to write the script and import the packages directly. Installation is a fallback for two cases only: an import fails, or the `markitdown` command is missing. In either case Claude installs just the missing package.